**`idp_hint=claude`**

`idp_hint=claude` is a parameter that Claude adds to the request it sends to a connector developer's authorization endpoint. It appears when the person picks **Continue with Claude** in Claude's connector dialog box, and it asks the developer to sign the person in with Claude and skip the login form. Picking **Use a different login** omits it. The parameter is part of signing in with Claude, a beta feature. In this example, `CLAUDE_CLIENT_ID` is the client ID that the developer's server uses for Claude:

```text
https://auth.example.com/authorize?response_type=code&client_id=CLAUDE_CLIENT_ID&...&idp_hint=claude
```